**Anthropic support needs to know which call I'm talking about. What do I give them? I use the Python SDK.**

Give them the request ID. The Claude API sends it in the `request-id` response header, and the Anthropic Python SDK copies it into a `_request_id` property on the object that most methods return, `client.messages.create()` among them:

```python
from anthropic import Anthropic

client = Anthropic()
message = client.messages.create(
    max_tokens=1024,
    messages=[{"role": "user", "content": "Hello, Claude"}],
    model="claude-opus-5-6",
)
print(message._request_id)  # for example, req_018EeWyXxfu5pfWkrYcMdjWG
```

Put that `req_...` value in your report. Read the property from the top-level returned object, because nested objects and messages built from a stream raise `AttributeError` when you read it.